# Three Supervision Styles Compared: Reviewing Handoff Memos

The `/semester-handoff` skill, part of the legal-clinic plugin in Anthropic's claude-for-legal repository, writes memos that pass active clinic cases from departing students to incoming ones. It regards both closing a case and moving it to a new student as consequential actions. The gate on those actions is the supervision workflow recorded under `## Supervision style` in the clinic's configuration file, `~/.claude/plugins/config/claude-for-legal/legal-clinic/CLAUDE.md`. The Part 0 role check, which confirms that a licensed supervising attorney owns the setup, reinforces that gate.

Each of the three styles handles a handoff memo differently.

| Style | What happens to the memo | How the professor reviews |
|---|---|---|
| Formal review queue | Every memo enters the review queue before release to the incoming student | Approves, edits or returns it |
| Configurable flags | The memo carries "CHECK WITH [PROFESSOR] BEFORE RELYING" | Informally, with the student responsible for checking in |
| Lighter-touch | The memo carries the standard AI-assisted label | Through the clinic's existing structure |

Only the formal style holds memos in a queue before release. When it is enabled, handoff memos route to `/supervisor-review-queue` for the professor's approval. Configurable flags place a duty on the student, who has to go to the professor before relying on the memo. Lighter-touch adds the label and leaves review to arrangements the clinic already has.

One rule does not vary with the style. A case-closing memo always needs the professor's sign-off before the case is marked closed in the handoff document. A clinic that chose lighter-touch supervision still routes case-closing memos to the professor before closure.